**`modelPicker` with `replaceBuiltInOptions` in Claude Code managed settings**

The `modelPicker` key in Claude Code's managed settings can hide older versions of a pinned model from the `/model` picker. Set its `replaceBuiltInOptions` field to `true` and name the rows to show in `options`. This configuration suits a deployment that pins Fable, Opus, Sonnet, and Haiku:

```json
{
  "modelPicker": {
    "replaceBuiltInOptions": true,
    "options": [
      { "model": "fable" },
      { "model": "opus" },
      { "model": "sonnet" },
      { "model": "haiku" }
    ]
  }
}
```

Hidden models can still be selected by ID, for example with `--model`. Blocking one requires restricting model selection.